Claude Enterprise in-app surveys are configured by an organization's admins. Admins can change questions or remove them, and they choose three things about delivery: who gets a survey, when it runs, and where it appears. The surveys themselves reach members as short cards at natural breaks in chat, Cowork or Claude Code, asking how Claude is helping.